Suppose an account manager's automation stalls whenever a customer asks how to upgrade or which way to buy, and the item sits until she notices it. Shahboz Ibragimov's Nakama, the agent fleet he runs on Claude Managed Agents at Anthropic Japan, avoids that wait. As he described on October 16, 2026, some items need a follow-up step, such as figuring out an upgrade path or a purchasing route, or escalating an issue to another team. The agent posts the action item to the Nakama's Slack channel and tags Claude. Claude Tag, which is Claude set up as a Slack workspace member, reads the thread, checks the rules and the terms that apply, lays out the options and drafts what's needed. It tags Ibragimov when a step needs his review or sign-off.